**Q: Any real numbers on what a lower compaction trigger saves on Claude Haiku 5.5?**

Anthropic ran 45-request conversations on Claude Haiku 5.5 through the Messages API, with the 5-minute cache, no tools, and 10,000 tokens of filler per user turn. The trigger is the prompt size at which the context gets summarized. Costs are at list prices, three sessions per setting:

| Setting | Cost per session |
| --- | --- |
| No compaction | $0.729 USD |
| 150,000 tokens (default) | $0.272 USD |
| 90,000 tokens | $0.082 USD |
| 50,000 tokens | $0.075 USD |

The large drop comes between the default and 90,000; going lower added little. Summaries were short here, 184 to 640 output tokens, since the text was filler.